**Why a custom connector save fails on a header name**

An error on saving a custom connector in Claude, after you typed your own request header name, can mean that the name is unapproved. To keep connector settings from becoming a way to send arbitrary header names to third-party servers, Anthropic checks every name entered through **Custom header** in the **Add custom connector** dialog first. Claude support is the place to ask for approval. Listed names such as `x-api-key` are usable by every connector.